Surprise costs, outdated membership lists and unwatched consumption each have a matching practice for Claude Platform workspaces. Against unexpected costs, and for fair resource distribution, an organization sets spend limits and rate limits. To confirm that only appropriate users can get in, it audits workspace membership periodically. To see how much each workspace consumes, it turns to the Usage and Cost Analytics API.